**Our internal survey shows more use than the analytics do**

*Staff report using Claude Code and Cowork daily, yet my Claude Enterprise Analytics API figures look thin. Before I blame the survey, where can the API undercount?*

Check three things. First, if some people reach Claude Code through Amazon Bedrock, the API returns none of that Claude Code activity. Second, if your organization has customer-managed encryption keys (CMEK), Anthropic leaves some Claude Code and Cowork details out of analytics, so code-change fields and skill counts can be zero or low. Third, some Cowork sessions run in the cloud, in Anthropic-managed environments instead of on the user's machine, and several connector counts miss use in those sessions. Any of the three can put the reported numbers below real use.